A tool call in a Claude Desktop on 3P Code session can run with no click and no prompt when it comes from a widget and a permission rule or the session's permission mode allows it. Every such call still passes through Claude Code's permission rules, the mode, and hooks. The widget in question is an MCP App returned by an MCP server that Claude Code connects itself, on the device or in WSL, and it calls tools of that same server. The ability begins with version 20.3155.0; in older versions these widgets make no tool calls.